**The MCP Registry accepted my MCPB package, so my `fileSha256` must be correct, right?**

Acceptance doesn't tell you that. `fileSha256` is the required SHA-256 hash of the MCPB artifact in `server.json`, and the MCP Registry does not validate it. MCP clients do validate the hash before installation to ensure file integrity, and downstream registries may implement their own validation as well.

To confirm the value yourself, hash the artifact you released and compare the output with what `server.json` contains:

```bash
openssl dgst -sha256 image-processor.mcpb
```

The MCP Registry is in preview, so breaking changes may occur before general availability.